Dele merges small tweaks to his documentation-linting plugin several times a week. He wrote a script that increments the release number on every merge, only so that the technical writers using Claude Code get each change. The script breaks often, and he has no use for numbered releases.

He can delete the script and stop declaring a version. When `version` is omitted, users of a Claude Code marketplace plugin track its commits instead of a version string. The field must be absent in two places: the plugin's `plugin.json` and its entry in `marketplace.json`, since Claude Code looks in both. His entry then looks like this:

```json
{ "name": "docs-linter", "source": { "source": "github", "repo": "your-org/docs-linter" } }
```

This works for installs other than an in-place load from a local-path marketplace or an install from a `command` source. Writers still get changes through auto-update, once it's on, or a manual update.